The Helium 10 plugin for Claude includes a group of ads tools: `execute_ads_query`, `get_ads_query_list`, `get_ads_query_materials`, `get_ads_query_platforms` and `get_ads_query_schema`. Ads is one of the three areas, with Research and Commerce, that the plugin's Claude marketplace listing names, and the listing says users can analyze campaign performance in Claude. An active Helium 10 Diamond plan is required.